# One Entry, Two Meanings: Server-Side and Client-Side Fallback Compared

Claude offers two built-in ways to move a refused request to another model. With server-side fallback, the Claude API makes the attempt. With client-side fallback, the SDK's refusal fallback middleware resends the request. Both use fallback entries that name a model and may carry a `speed`, but the same entry does not always behave the same way. The comparison below assumes that the original request set `speed: "fast"`.

**The entry leaves `speed` out.** Server-side fallback adapts: the attempt runs fast where fast mode is available and has room, and drops to standard speed otherwise. The middleware retries at `"fast"`, and a model with no fast mode rejects that retry with a 400 error. When the retry meets a 429 or 529 error instead, the middleware resends it once without `speed`.

**The entry should run at standard speed.** On the server side, `speed: "standard"` does this. On the client side, use `null` rather than `"standard"`, so that `speed` disappears from the retry.

**The entry says `"fast"`.** Both mechanisms treat it as fast only. In server-side fallback, naming a model that lacks fast mode turns the entire request into a 400 error. If the model does have fast mode but your limit on it is 0 or used up, the response is the earlier refusal.

A list of entries copied from a server-side configuration into the middleware needs review for this reason. An omitted `speed` is harmless on the server side for a model without fast mode, and it produces a 400 error on the client side.